The operations lead at a courier company keeps a written inventory of everything the dispatch team adds to Claude. A dispatcher has asked for a weather plugin, and the lead needs the exact names of the tools it brings.

For the AccuWeather® plugin, the Claude marketplace listing shows nine tools:

```
widgets-current-claude
widgets-daily-claude
widgets-gov-alert-map-claude
widgets-historical-claude
widgets-hourly-claude
widgets-map-claude
widgets-minutecast-claude
widgets-search-claude
widgets-todayTonightForecast-claude
```

Every name begins with `widgets-` and ends with `-claude`. Eight are written entirely in lowercase, and `widgets-todayTonightForecast-claude` is the one exception, with a capital T in "Tonight" and a capital F in "Forecast". The lead can copy the nine names into the inventory as written, under AccuWeather®, which its listing describes as offering hyper-local forecasts and alerts.